A forest-inspired color palette, chosen to be distinctive and to avoid typical AI-generated aesthetics, is the look requested for an app in which users set up projects, manage backlogs, plan sprints and view progress in dashboards and reports. The interface is also meant to feel polished and professional. Epics, issues, sprints, Kanban boards, dashboards and filtering make up the feature list. These requirements come from the build plan for Canopy, the sample application specified for the coding agent in Anthropic's archived AWS re:Invent 2025 demo repository, `anthropics/riv2025-long-horizon-coding-agent-demo`.